On a whiteboard at a wedding-planning company, the team has listed what its assistant lacks: web search, the firm's own seating-chart function, a connection to an outside calendar service, and knowledge of the house rules for timelines. Nobody knows which setting holds which item.

An agent in Claude Managed Agents (beta) is a reusable configuration, and three of its fields cover the list. `tools` defines the tools available to the agent and combines three kinds: pre-built agent tools (the toolset `agent_toolset_20260401` includes web search), MCP tools, and custom tools such as the seating-chart function. `mcp_servers` lists MCP servers, which provide standardized third-party capabilities; a calendar service that offers such a server belongs there. `skills` supplies domain-specific context with progressive disclosure, which suits the timeline rules. None of the three is required, since only `name` and `model` must be set.